**The work item's `secret` field**

`secret` (`work.secret`) on a self-hosted Claude Managed Agents work item is a credential for that one session. `EnvironmentWorker` authenticates with it when downloading the memory stores attached to the session. It can reach the worker in two ways. By default `handle_item()` looks in the environment variable `ANTHROPIC_WORK_SECRET`. Code can also hand it over explicitly, under the name `work_secret=` in Python, `workSecret` in TypeScript or `WorkSecret` in Go. The value belongs only in the sandbox serving that session and should never be logged.